An uncoded `400` is one of two ways the Claude Tag API refuses a channel removal from Terraform; the other is `slack_channel_enabled`. The `400` without a code tells you that the channel has a setting that stops the API from removing it. Turning Claude off changes nothing in this case. Stop managing the channel in Terraform, with a `removed` block or `terraform state rm`, and ask an organization owner to remove it in claude.ai. The API is beta and for Claude Enterprise organizations only.